**Add a Telemetry Destination Workspace on Claude Platform on AWS**

Add a Telemetry Destination Workspace, on Claude Platform on AWS, is a POST signed with AWS SigV4 and sent to the regional host `aws-external-anthropic.$AWS_REGION.api.aws`. It puts one workspace on a telemetry destination's list. The curl example passes the AWS access key pair through `--user`, the session token in `x-amz-security-token`, and `$ANTHROPIC_AWS_WORKSPACE_ID` in the `anthropic-workspace-id` header.

```bash
curl https://aws-external-anthropic.$AWS_REGION.api.aws/v1/organizations/telemetry_destinations/$DESTINATION_ID/workspaces/$WORKSPACE_ID \
    -X POST \
    -H 'anthropic-version: 2026-10-21' \
    --aws-sigv4 "aws:amz:$AWS_REGION:aws-external-anthropic" \
    --user "$AWS_ACCESS_KEY_ID:$AWS_SECRET_ACCESS_KEY" \
    -H "x-amz-security-token: $AWS_SESSION_TOKEN" \
    -H "anthropic-workspace-id: $ANTHROPIC_AWS_WORKSPACE_ID"
```